Naming Claude Opus 4.8, Opus 4.7 or Sonnet 5.5 as the advisor yields an invalid pair when the executor is `claude-sonnet-5-6`. In the Claude API's advisor tool (beta), the executor model consults the advisor model for guidance mid-generation, and Claude Sonnet 5.6, the best combination of speed and intelligence, takes advice from ten models. Six are the Mythos and Fable models at versions 5.2, 5.1 and 5, three are Opus 5.6, 5.5 and 5, and the only Sonnet is Sonnet 5.6.